**Q: hillclimb: what is it, and does it work on system prompts?**

`/claude-api hillclimb` is one of Anthropic's Claude API skills, and it can iteratively improve an app against an existing eval, meaning a set of test tasks that scores the app. It works from an eval you already have, and a separate skill, `/claude-api build-eval`, can help create one. As for system prompts, yes: Anthropic's October 22, 2026 article on folding subagents into a main agent loop says hillclimb can be used on an agent's system prompt, and also on skill and tool descriptions when comparing a folded-in subagent with the original.